**Deployment plan: one Java application in four environments**

A Java application that calls Claude Models on Google Cloud (Anthropic managed) is going to run in four places. This plan records where its Google access token comes from in each.

**Shared starting point.** For the first three environments, the application uses `GoogleCloudBackend.fromEnv()`. That call reads Application Default Credentials (ADC) together with the environment variables for project, location, workspace ID and base URL, such as `ANTHROPIC_GOOGLE_CLOUD_PROJECT` and `ANTHROPIC_GOOGLE_CLOUD_WORKSPACE_ID`.

**1. Compute Engine.** No credential setting is needed. The client automatically uses the service account attached to the workload, as it would on GKE or Cloud Run.

**2. A server that holds a service account key file.** Point ADC at the file:

```bash
export GOOGLE_APPLICATION_CREDENTIALS=/path/to/key.json
```

The variable belongs to ADC. The SDK client has no credential environment variable of its own, so there is no `ANTHROPIC_` setting for the key file.

**3. An environment that uses Workload Identity Federation.** Configure it the way you would for any Google Cloud API. Service account impersonation is handled likewise.

**4. A network where a proxy attaches the token.** Here the application sets `.skipAuth()`, and the client sends requests without an `Authorization` header. Skipping authentication can't be combined with the credential options, so this build must not also call `.bearerTokenSupplier()` (the token provider option) or `.googleCredentials()` (the credentials object option).